**Questions and answers about a loaded claims corpus**

These answers concern the fraud-detection skill in Anthropic's anthropics/healthcare repository, whose LOAD-CLAIMS.md guide maps a payer's raw claims into a canonical DuckDB corpus.

*What does `validate.sql` examine?*
It covers four areas: row counts against the payer's original data, the null rate of every required column, value formats, and referential integrity. The referential test requires each `claim_lines.claim_id` to be present in `claims`.

*Which columns count as required for the null-rate check?*
There are five: `claim_id`, `billing_npi`, `hcpcs`, `dos_from` and `allowed_amount`.

*Which values pass the format checks?*
A `billing_npi` must satisfy `billing_npi ~ '^\d{10}$'`, meaning ten digits and nothing else. An `hcpcs` value must satisfy `hcpcs ~ '^[A-Z0-9]{5}$'`, meaning five characters drawn from uppercase letters and digits.

*How are state-specific checks routed?*
Routing comes from `enrolled_state` in the `enrollment` table, which holds the state where the member is enrolled according to the 834 feed or member master. Detector D3 relies on it for state-excluded-provider checks, while D4, D19 and D20 rely on it for state policy lookup.

*How do detectors reach the data?*
They attach the corpus next to the public reference tables:

```sql
ATTACH '<dataRoot>/data-cache/reference/<q>/reference.duckdb' AS ref (READ_ONLY);
ATTACH '<dataRoot>/data-cache/corpus.duckdb'                  AS corpus;
```

As the first statement shows, the reference database is opened read-only.